**`TaskUpdate` input in the Python Agent SDK**

`TaskUpdate` patches an existing task in the Claude Agent SDK for Python. Only `taskId` is required; every other field is optional:

```python
{
    "taskId": str,  # ID of the task to patch
    "status": Literal["pending", "in_progress", "completed", "deleted"] | None,
    "subject": str | None,
    "description": str | None,
    "activeForm": str | None,
    "addBlocks": list[str] | None,  # Task IDs this task now blocks
    "addBlockedBy": list[str] | None,  # Task IDs that now block this task
    "owner": str | None,
    "metadata": dict | None,
}
```

In Claude Code v2.1.268 and later, the tool is available by default on Claude Opus 4.7, Claude Sonnet 4.6, Claude Haiku 4.5 and earlier models, and through opt-in elsewhere.